**Q: Will I need to restate our fund's criteria for every deal I run through Anthropic's deal-screening skill?**

The skill is written so that you shouldn't have to. In the private-equity plugin of anthropics/financial-services, the deal-screening skill tells Claude to ask for the fund's investment criteria upfront if this is the first screening. It then tells Claude to save the screening criteria in memory for future deals, with one condition: saving happens once the criteria are confirmed. Those criteria supply the targets for the skill's pass/fail table, which covers items such as revenue range, EBITDA margin, sector fit and geography.